**I couldn't make it to Code w/ Claude 2026 in San Francisco, but a coworker told me the talks were recorded. Is that right, and would it include the one about Claude Code?**

Your coworker is right. Code w/ Claude 2026 San Francisco was Anthropic's developer conference, and it featured keynotes, demos and conversations with the teams behind Claude. Anthropic recorded these and offers them for replay. The Claude Code talk is among them: "What's new in Claude Code," which Dickson Tsai of Anthropic gave on May 6, 2026, has a "Watch recording" option on its session page at https://claude.com/code-with-claude/session/sf-whats-new-in-claude-code.